A trade association's operations lead runs a dozen online gatherings a year and wants an internal tool to set them up, change their details and remove cancelled ones. The Events tag of the Zoom Events API covers this with six operations, as listed in the reference file of the partner-built Zoom plugin in Anthropic's knowledge-work-plugins repository:

```
GET    /zoom_events/events                          getEvents
POST   /zoom_events/events                          createEvent
GET    /zoom_events/events/{eventId}                getEventInfo
PATCH  /zoom_events/events/{eventId}                updateEvent
DELETE /zoom_events/events/{eventId}                deleteEvent
POST   /zoom_events/events/{eventId}/event_actions  EventActions
```

The shorter path handles the collection: GET lists events and POST creates one. Adding `{eventId}` targets a single event, which is read with GET, updated with PATCH and deleted with DELETE. Event actions have their own path and use POST. All paths are appended to the base URL `https://api.zoom.us/v2`.